**A build log that looks like a test result**

Suppose a `run_tests` call is still in progress and another tool returns a build log with a line that resembles a test outcome. Claude, for example `claude-opus-5-6` working as a coding agent, sometimes takes text like that line for the pending call's actual result. Nothing in the Messages API can stop this from happening, which leaves the planning to the developer's application. The situation belongs to async tools, the feature in which a call is marked `status: "running"` until its real `tool_result` block is sent.